A systems administrator has been handed a file holding several certificates and a private key, and wonders whether she can pass the whole thing to Terraform for her tunnel. She cannot. In the Anthropic Terraform provider, the `ca_certificate_pem` argument of `anthropic_beta_tunnel_certificate` takes a PEM-encoded X.509 CA certificate with three constraints: it must contain exactly one certificate, it must contain no private-key material, and its maximum size is 8KB.

She extracts the single CA certificate that her gateway's server certificate chains to and passes only that:

```terraform
ca_certificate_pem = var.tunnel_ca_pem
```

Later edits have a consequence too. Changing `ca_certificate_pem` to a different certificate replaces the resource, meaning Terraform destroys it and re-creates it.